To begin designing a physical object from the Claude sidebar, hover over Your library or Artifacts and click "+"; this route exists on the web and in Claude Desktop. The entry to pick is "3D Builds," sometimes found under "More," and a description of the object comes next. A chat message reaches the same feature when it names 3D Builds and describes the item, for instance a headphone hook for a 25 mm desk, printed in PLA. Both routes open Claude 3D Builds, a beta feature of the Pro, Max, and Ultra plans.